A request to "remove" a review category from a product counsel profile in Anthropic's Product Counsel plugin is not meant to end in deletion. Claude's instructions are to propose the marker `[Not in scope — route elsewhere]` and to identify which plugin or team takes the category over. The rule against ever deleting a profile section is one of the guardrails of `/product-legal:customize`, a skill in the anthropics/claude-for-legal GitHub repository.